Marcus tutors maths online through an app his cousin is coding. He wants to send worksheets to students during a lesson and save each session so absent students can watch it later.

His cousin is using the Zoom Meeting SDK, and the Zoom plugin's singleton hierarchy guide points to two cross-platform controllers for this. Messages and worksheets go through `IMeetingChatController`, obtained with `GetMeetingChatController()`, which handles in-meeting chat and file transfer. Saving the lesson is the job of `IMeetingRecordingController`, obtained with `GetMeetingRecordingController()`, which controls both local and cloud recording.

```cpp
IMeetingChatController* chatCtrl = meetingService->GetMeetingChatController();
IMeetingRecordingController* recordingCtrl = meetingService->GetMeetingRecordingController();
```

A third cross-platform controller has a similar-sounding role but a different stated purpose. `IMeetingRawArchivingController`, from `GetMeetingRawArchivingController()`, provides raw archiving for compliance. For lesson replays, the recording controller is the one that matches Marcus's goal.